Some problems with a Claude API call live in the headers and others live in the payload, and either side of the exchange can be at fault. The `ant` command-line tool needs no separate switches for these cases. One flag prints headers together with body, first for what the CLI sent and also for what it received, while hiding API keys through redaction.

```bash
ant --debug beta:sessions:events list --session-id session_01...
```

That flag is `--debug`, used above on the beta command that lists a session's events. Its output goes to stderr.